**`platform_app_attest_authentication`**

`platform_app_attest_authentication` is an activity type in the Claude Compliance API feed served by `GET /v1/compliance/activities`. It records that an attested mobile device attempted to exchange an Apple App Attest assertion for Anthropic API credentials. The entry covers the attempt, whether the exchange succeeded or was denied. An optional `request_id` field holds the Anthropic API request identifier, which is provided for correlation.

```
GET /v1/compliance/activities?activity_types[]=platform_app_attest_authentication
```